`client.organization` is the namespace under which Anthropic's SDK exposes the organization management endpoints of the Claude Platform Admin API. The spelling changes in some languages:

| Language or tool | Namespace |
| --- | --- |
| C#, Go | `client.Organization` |
| Java, Rust | `client.organization()` |
| PHP | `$client->organization` |
| `ant` CLI | `ant organization` |

Python uses the base form, as in `client.organization.retrieve()`, which returns organization info.